# OEE figures that look wrong but are reported as they stand

The daily-production-report skill in Anthropic's Claude for Manufacturing plugin produces a plant's morning production report. One of its central measures is OEE (overall equipment effectiveness), which it always shows as three separate components: availability, performance and quality. Several situations produce an OEE picture that invites tidying, and the skill has a rule for each.

The first is availability above 100%. According to the skill, this can happen when a machine ran unscheduled overtime. The instruction to Claude is to report the figure and not to clamp it, so the number on the page stays above 100%.

An opposite case is an asset that appears in the plan but has no output data. Such an asset is unreported, and the skill states that it is "not 0% OEE". Claude is told to name the asset, to exclude it from averages, and to say that the exclusion was made.

A third complication is time. Where three shifts cross midnight, output has to be attributed to one production day or another. The production-day attribution rule is configured per site, and the morning report states which convention is in use.

The last case concerns the floor view, a schematic that draws each machine's figures where the machine sits and colours it according to the plant's OEE thresholds. When the plant has no thresholds of its own, the skill uses the defaults and labels them as defaults. When there is no floor layout on file at all, the report carries one line saying that none is on file and how to set one up, and the rest of the report is unchanged.